An open source project's administrator, Noor, is writing contributor guidelines. Some helpers can manage labels but can't push code, and she needs to tell them what control they have over the agent that fixes pull requests.

PR Steward, which works on GitHub pull requests, ties each action to repository access:

| Action | Who can do it |
| :- | :- |
| Start or stop with a comment, such as `@claude steward` or `@claude stop` | A person with write access to the repository |
| Start by adding the `claude-pr-steward-watching` label | A person with write access |
| Stop by removing that label | Any person GitHub allows to remove labels |

Starting PR Steward by comment or label therefore takes write access. Noor's helpers without write access can't use the comment commands, but if GitHub lets them remove labels, they can stop PR Steward by taking `claude-pr-steward-watching` off the pull request.